**The Juniper Square plugin for Claude: an overview**

Juniper Square has a plugin on the Claude marketplace, listed at claude.com/marketplace/plugins/juniper-square. The listing describes Juniper Square as "the operating system for the private markets" and says that users of the plugin can query and act on their data across investor contacts, fund offerings, positions, subscriptions, documents and more.

The plugin has two kinds of components. One is a connector named Junipersquare, which connects to mcp.junipersquare.com. The others are six skills, each written for a particular job: capital-call-follow-up, contact-import, data-room-builder, document-coverage-audit, entity-org-chart and investor-tearsheet.

Two of the skills show what "query and act" means for two of the data types that the listing names.

Investor contacts are the subject of contact-import, which adds a list of people to the Juniper Square CRM (its customer relationship management system) without creating duplicates. The input can be a conference list, a CSV, a spreadsheet, a Preqin export or a pasted table. The skill matches every row against the contacts that already exist.

Positions appear in entity-org-chart, which offers two outputs. The first is an org chart of the investment entities in a Juniper Square workspace, drawn as boxes and lines with ownership shown on every link and published as a Claude artifact. The second is a roll-up table that lists every position a fund owns.